**When a Claude chat or project comes up for deletion**

A standalone chat in Claude Enterprise is timed from its most recent message, and a project is timed from its most recent update. A chat stored within a project does not follow its own timer, because the project's window governs it. These rules take effect when the organization replaces the default of indefinite storage with scheduled automatic deletion, which it does by setting a custom retention window.